A university lab administrator runs one Linux workstation that several students log into. One student tests MCP servers from the terminal, and the administrator was about to write a cron job that resets permissions so classmates cannot use that student's open connections.

The MCP Inspector v2 already handles this for `mcpdod`, the background daemon that holds connections for the `mcpdo` command. The daemon directory (default `~/.mcp-inspector`) has mode `0700`; on Unix it is created that way, or tightened if it already exists. Each file the daemon writes there has mode `0600`: `mcpdod.sock`, `mcpdod.lock`, `mcpdod.token` and `mcpdod.log`.

Other non-root users therefore cannot reach the socket. Root still can, and so can any process running as that same student. For a hard boundary against same-user processes, use a separate user account or a container.